**How to ask Claude about the Anthropic Economic Index**

The Anthropic Economic Index measures how AI is actually being used in the economy. Anthropic's connector for the index lets you explore that data by asking Claude questions. These steps describe how to begin.

1. **Find the connector.** The Anthropic Economic Index connector is available in claude.ai, and anyone can use it to ask Claude about AI use.

2. **Choose an angle.** The connector covers how AI is being used across occupations, tasks, and places. Deciding which of these you care about gives your question a clear subject.

3. **Ask your question.** Anthropic offers two examples. One asks which occupations use AI the most, a question that looks across occupations. The other asks what kinds of tasks teachers use Claude for, which starts from a single occupation and looks at the tasks within it.

4. **Adapt the examples.** The teacher question has a reusable pattern, since it pairs an occupation with a request for the tasks involved. The question about which occupations lead is the broader starting point when you have no particular job in mind.

5. **Go to the full data when you want it.** The connector does not replace the published datasets. The full Anthropic Economic Index datasets stay freely available on Anthropic's website, so you can ask Claude first and turn to the datasets themselves afterward.